The consents repository, the company's resolution language, its state of incorporation and its board composition are all kept in one place for Anthropic's corporate-legal plugin: under the Board & Secretary heading of `~/.claude/plugins/config/claude-for-legal/corporate-legal/CLAUDE.md`. Loading that part of the file is step one that the plugin's written-consent skill, in the anthropics/claude-for-legal repository, sets for Claude when it is asked to draft a unanimous written consent of a board or committee.